In Anthropic's human-resources plugin, the interview-prep skill sets out five principles under the heading "Interview Design Principles". Interviews should be structured, competency-based and evidence-based. They should also be run by a diverse panel, and they should be scored. The skill numbers the principles 1 to 5 in that order and gives each a one-line explanation.